An energy-bill analyzer rolls out a beta through a feature flag evaluated on each request. Conversations that flip between on and off lose Claude's prior reasoning, although logs show that the JSON being sent never changed.

Preserved thinking on the Claude API runs a prefix check on every replayed `thinking` block, and the tool set is part of what it compares. Request headers are normally outside the comparison. The exception is a beta that makes the API inject a tool server-side, such as code execution or the web-search fallback. Enabling it changes the tool set even with an identical body, so two matching payloads can differ for the check.

Evaluate the flag once per conversation, store the result, and send the same choice on every later request. When debugging, log headers beside bodies and look first for these tool-injecting betas.